The Claude Console offers two administrative paths on Claude Platform on AWS in addition to the API. First, a user with the Admin role can create, update or archive workspaces there, the same operations served by the `/v1/organizations/workspaces` routes. Second, encryption keys can be registered and attached in the Claude Console. Workspaces have one more option: the AWS Console also supports creating, updating and archiving them.